**Q: Which Gusto calls and fields does the month-end close use?**

The month-end-prep skill in Anthropic's Small Business plugin makes two Gusto reads.

The first is `list_payrolls` with `include=totals`, filtered on `check_date` within the month. It uses `totals.gross_pay`, `totals.employer_taxes`, `totals.employee_taxes`, `totals.net_pay` and `check_date`. The list may also carry `pay_period.start_date` / `end_date`.

The second is `list_contractor_payments`, with `start_date` and `end_date` set to the first and last day of the month and with `group_by_date=true`. It uses `total.wages` and `total.reimbursements`.

These totals feed the skill's cross-check of payroll against the ledger's payroll expense for the month.